# Glossary: terms for compaction at a token threshold

These entries cover compaction on the Claude Messages API, with figures from Anthropic's tests.

**Trigger.** The prompt size at which a conversation is summarized. The default is 150,000 tokens and the lowest allowed value is 50,000.

**Whole prompt.** The quantity compared with the trigger. It includes the system prompt, tokens read from the prompt cache, and tokens written to it. Three sessions on Claude Haiku 5.5 with a 22,000-token system prompt and a 50,000-token trigger showed that the system prompt counts.

**Triggering request.** The first request whose whole prompt has reached the trigger. In an August 2026 triage-agent test on Claude Sonnet 5 with an 80,000-token trigger, it was request 22 in 16 of 21 sessions and always fell between requests 21 and 25.

**Overshoot.** The amount by which a prompt passes the trigger, which is not a ceiling. In the October 21, 2026 test on Claude Haiku 5.5, where each user turn added 10,000 tokens of filler, the summary's prompt (the triggering prompt plus 44 tokens) ran as much as 7,269 tokens over. A 90,000-token trigger produced a 97,269-token prompt.

**Summary pricing.** The summary and the reply are billed individually, each according to its own prompt's size. In that Claude Haiku 5.5 test, the default trigger left all 3 summaries per session, plus 15 of 45 replies, on prompts above 100,000 tokens, where the model's long context prices apply.

**Second compaction.** A session can compact again. Two no-change sessions in the Claude Sonnet 5 test did so near the end. Those repeats, along with the other arm's early low-effort requests, explain why the arm that changed effort and added a tool right after compaction totaled less than the no-change arm. Caching does not explain it.